Process substitution is the shell feature that the interactive session loop of Anthropic's `ant` CLI uses to keep a Claude Managed Agents (beta) event stream open while other commands run. The stream is attached to a file descriptor whose number lands in the variable `stream`:

```sh
exec {stream}< <(ant beta:sessions:events stream --session-id "$SID" \
  --transform '{type,text:content.#(type=="text").text,err:error.message}' --format jsonl)
```

After this line the script pauses briefly, sends its message, reads events from the descriptor, and finally releases it with `exec {stream}<&-`. Running the loop requires `jq` and `ant` 2.14.1 or later.